Before relying on a review memo, a commercial counsel at a food distributor asks whether the citations in it will have been checked. For the `commercial-legal` plugin in Anthropic's claude-for-legal repository, that depends on one connection. The plugin's cold-start-interview skill tells Claude to raise it at the end of setup: "Before your first contract review: connect a research tool. Without one, I'll flag every citation as unverified — with one, I verify them against a current database."

How he connects it depends on where he works. In Cowork, he goes to Settings → Connectors. In Claude Code, he authorizes the tool when a skill prompts him. If he skips this step, every citation in his reviews carries the unverified flag. Either way, the plugin presents its output as a draft for attorney review.